**Decision guide: is it an authentication, identity or audit topic for the MCP Enterprise IG?**

The Enterprise Interest Group (Enterprise IG) of the Model Context Protocol (MCP) community gathers enterprise deployment requirements. Three of its scope areas sit close together, and the guide below separates them.

*Choose enterprise authentication and identity* when the question concerns enterprise-managed auth patterns. This area covers integration with an identity provider (IdP) through SSO, SAML or OIDC, token lifecycle management, On-Behalf-Of (OBO) token exchange flows, and fine-grained authorization with Rich Authorization Requests. The requirements are gathered to inform the Authorization IG and related SEPs (MCP specification proposals).

*Choose identity propagation and session context* when an identity is already verified and the question is how it is surfaced and conveyed across MCP clients, servers and downstream services for policy enforcement and audit. The topic is adjacent to authentication but has a distinct focus. Spawned-agent and delegated-agent cases belong here: identity lineage, least-privilege for child agents, descendant revocation, and auditability across multi-agent chains.

*Choose audit, observability and compliance* when the question concerns records and evidence. The group explores standardized audit trail formats for MCP tool invocations, integration with enterprise SIEM (security information and event management) and observability platforms, and evidence generation for SOC 2, HIPAA, GDPR and the EU AI Act. Sector-specific patterns are included, such as handling PHI (protected health information) and data flows scoped by a BAA (business associate agreement) in healthcare.

Whichever area fits, the result is structured practitioner input on enterprise-specific requirements. The Enterprise IG delivers that input to the Authorization IG, the Security IG, the Gateways IG and other groups.